**Q: My Managed Agents sessions run fine, but my webhook endpoint never gets called. No errors anywhere. What should I check first?**

Check for a workspace mismatch. Anthropic webhooks are workspace-scoped: an endpoint registered in the Console receives events only for sessions in that same workspace. If your Anthropic credentials belong to workspace A and you registered the endpoint in workspace B, you get zero deliveries, and the failure is silent.

The setup guide for the Linear × Claude Managed Agents quickstart gives the fix. Open the Console's Webhooks page and set the workspace picker to match the Workspace column on your API key. If you authenticated with `ant auth login` instead, match the workspace that command signed you into.